When a first set of meditation or sleep suggestions is not quite right, a user talking with Claude can adjust it in three ways, by length, language, or voice, or say "more like this" to get similar content. Hearing additional material from a teacher the user has come to love is possible too. The Claude marketplace integration offering these refinements is Insight Timer.